The example report of the review-reputation skill, in Anthropic's small-business plugin, says how complete each body of reviews is. Yelp, which was read from the web, is flagged as partial: the public page paginates and older reviews were not readable. The Google reviews came from an export that the owner, Ray Okonkwo, downloaded, and the report describes that export as complete for the window of Apr 28 to Jul 27, 2026.